**Are "Amazon Bedrock API key" and "bearer token" the same thing?**

*AWS pages say API key, my teammate says bearer token. Two credentials or one? And when would I use it with Claude?*

One credential, two names: Amazon Bedrock API key is AWS's term for the bearer token. With it, you can call Claude in Amazon Bedrock on the `bedrock-mantle` endpoint without signing requests with AWS credentials. Use it when your software can't sign requests. Otherwise prefer a Bedrock service role or an IAM assumed role, because AWS recommends signing with temporary AWS credentials whenever possible, which makes the bearer token the least preferred of the three authentication paths.